`organizationAnnouncement` in Claude Desktop on 3P (since 5.1231.0) shows users a closable message, and in the Admin Console a group can have a message of its own. That group message keeps the organization's `id` and `placement` unless the group sets its own values. `id` decides when a closed message is shown again, and `placement` chooses between an `inline` card and a `modal` dialog.